**Q: How does my code tell "Claude wants a tool run" apart from "Claude is finished"?**

Check `stop_reason` on the Claude API response. In the Claude Cookbook customer service agent recipe (April 3, 2024), the value `"tool_use"` signals that Claude wants a tool executed, so the Python code keeps looping while that value appears:

```python
while response.stop_reason == "tool_use":
```

Inside the loop, the program runs the requested tool, sends the result back and stores the new response, which is then tested again. In the recipe's sample output, the question about customer C1's email first produced `tool_use`, and the reply containing the final answer came back with the stop reason `"end_turn"`, which ended the loop.